**Skipping a hand-written tool loop for web automation**

Handling every browser tool call yourself is optional in Python and TypeScript. You supply a driver, either a partner's or one you write, and the SDK takes care of the loop and your configured checks. To learn what a driver looks like, read the minimal Chromium example that uses the Chrome DevTools Protocol, found under `browser-toolset` in `anthropics/claude-quickstarts`; it is not meant for production. The feature behind this is the SDK browser toolset for Claude's browser use tool, currently in beta.